**Q: If a client can't show elicitation forms, the MCP SDK quietly falls back to something else, doesn't it?**

It doesn't. According to the elicitation reference of the `build-mcp-server` skill in Anthropic's `mcp-server-dev` plugin, the SDK throws `CapabilityNotSupported` when the client doesn't advertise elicitation, the feature by which a server pauses a tool call to collect form input from the user. No graceful degradation is built in. The reference puts the consequence in capitals: "You MUST check and have a fallback." Its TypeScript example does the check by reading `server.getClientCapabilities()` before it elicits, and its Python fastmcp example wraps the request in a `try` block and catches the exception.